Guests at a hotel chain text the front desk, and a small service labels each message "housekeeping", "maintenance", or "reception". A label is a word long, so the developer set a tiny ceiling on reply length. On Claude Haiku 5.5, some messages get no label at all, although no error appears.

The ceiling is `max_tokens`, and values carried over from Claude Haiku 4.5 remain valid. What differs is that Claude Haiku 5.5 has adaptive thinking on by default, and thinking tokens count toward `max_tokens`. A small limit can be used up by a `thinking` block, so the response stops before any text is written. Raising `max_tokens` to leave room for both the thinking and the label solves it. There is ample headroom: Claude Haiku 5.5 returns up to 128k output tokens, twice the 64k of Claude Haiku 4.5.